The Qt5 libraries that the Zoom Video SDK for Linux needs are specific versions bundled inside the SDK package, and the system Qt5 is not a substitute. The Zoom plugin's `video-sdk/linux` skill, in Anthropic's knowledge-work-plugins repository, has developers copy them from `samples/qt_libs/Qt/lib/` into `lib/zoom_video_sdk/` and then create symlinks in that directory:

```bash
# Copy from SDK package
cp -r samples/qt_libs/Qt/lib/* lib/zoom_video_sdk/

# Create symlinks
cd lib/zoom_video_sdk
for lib in libQt5*.so.5; do ln -sf $lib ${lib%.5}; done
```